**I keep losing track of which builder goes inside which when defining a Claude Managed Agents environment in Java. Can someone lay out the layers?**

There are three, all from `com.anthropic.models.beta.environments`. The outermost is `EnvironmentCreateParams`, which has `.name(...)` and `.config(...)`. The config value is a `BetaCloudConfigParams`, which has `.networking(...)`. The networking value is a `BetaLimitedNetworkParams`.

```java
import com.anthropic.models.beta.environments.BetaCloudConfigParams;
import com.anthropic.models.beta.environments.BetaLimitedNetworkParams;
import com.anthropic.models.beta.environments.EnvironmentCreateParams;

var params = EnvironmentCreateParams.builder()
    .name("reports-env")
    .config(BetaCloudConfigParams.builder()
        .networking(BetaLimitedNetworkParams.builder()
            .allowPackageManagers(true)
            .allowMcpServers(true)
            .build())
        .build())
    .build();
```

Each layer closes with its own `.build()`, innermost first. Pass the finished object to `client.beta().environments().create(...)`, the beta method in the Anthropic Java SDK that creates the environment.